# Advising Claude Sonnet 5.6: a short textbook passage

The Claude API advisor tool (beta) joins two roles. The executor, set in the request's `model`, writes most of the tokens. The advisor, set in the tool definition's `model`, is consulted for planning. Claude Sonnet 5.6 shows how the two roles follow different rules.

As an executor, `claude-sonnet-5-6` has several groups to choose from. One consists of `claude-opus-5`, `claude-opus-5-5`, `claude-opus-5-6`, `claude-fable-5` and `claude-mythos-5`, which advise all supported executors other than `claude-fable-5-1`, `claude-mythos-5-1`, `claude-fable-5-2` and `claude-mythos-5-2`. Claude Opus 5.6 comes with a condition: it requires data retention, and an organization that doesn't meet the requirement gets a 400 and should pick `claude-opus-5-5`. A wider-reaching group is `claude-fable-5-1` and `claude-mythos-5-1`, turned away only by the two 5.2 executors. When those 5.1 models execute, they take just each other, themselves, `claude-fable-5-2` or `claude-mythos-5-2`. The 5.2 models can advise Sonnet 5.6 as well.

As an advisor, `claude-sonnet-5-6` serves nine executors: `claude-haiku-4-5`, `claude-haiku-5-5`, `claude-sonnet-4-6`, `claude-sonnet-5`, `claude-sonnet-5-5`, `claude-sonnet-5-6`, `claude-opus-4-6`, `claude-opus-4-7` and `claude-opus-4-8`. The relationship with the Opus 5 line runs one way. Opus 5.6, Opus 5.5 and Opus 5 may advise Sonnet 5.6, but it may not advise them, nor any Fable or Mythos executor.

A valid pairing makes the advisor available, but a Sonnet 5.6 executor cannot be compelled to call it through forced `tool_choice`, which this model rejects. The same is true of `claude-sonnet-5-5`, `claude-opus-5-5`, `claude-opus-5-6`, `claude-fable-5-1`, `claude-mythos-5-1`, `claude-fable-5-2` and `claude-mythos-5-2`. With these eight, the prompt does the nudging, for example: "Consult the advisor before you settle on a plan."